**Q: On Windows, I redirect input into a `claude plugin` command and it errors out when changing marketplaces. Org uses server-managed settings. Cause?**

With input piped or redirected on Windows, the command can't read the keyboard, so you can't answer the security approval dialog. On macOS and Linux this happens when it also can't open `/dev/tty`. If the command still prints to a terminal and Claude Code isn't waiting for the settings fetch at startup, delivered settings needing approval aren't applied. Without cached settings, a command that changes plugins or marketplaces stops with an error; with a cache, it runs on the last-approved settings. The dialog appears the next time you run `claude` in a terminal. Piping or redirecting the output too makes it a non-interactive run.